**If we move our huge, photo-heavy brochures to the Files API, can we stop worrying about Claude requests failing on them?**

No. Uploading a PDF with the Files API and referencing it by `file_id` keeps the request payload small, but it doesn't guarantee success. A request with a large PDF can still fail before it reaches the page limit, which is 600 pages, or 100 when the request's context window is under 1M tokens.

Two remedies are worth building into your pipeline. One is to split the brochure into sections and send those separately. The other is to downsample the embedded images in large files, which can help because Claude processes each PDF page as an image.